Cache reads are the part of Claude API prompt caching that affects latency. The prefix is the opening portion of a prompt, and a read lets the API skip reprocessing a prefix that is already cached. As a result, time to first token (TTFT), the wait before the first output token arrives, falls on every call that reads the cache. The direction of the effect is consistent, but the number of seconds saved depends on the model, the workload, traffic load, time of day and the network.